A new client has just signed with Kwame's accounting firm. Its suppliers and customers need to be entered and grouped, its products set up, and its paperwork attached, and the client also wants quotes and purchase orders prepared. Kwame wonders whether a Claude plugin for Xero reaches beyond journals and invoices.

Meridian Connector for Xero, which delegates client accounting work to Meridian Starter from Claude or Cowork, lists tools for these records. Contacts are covered by `create-contact`, `create-contact-group` and `add-contact-group-contacts`. Items and quotes have `create-item` and `create-quote`. Purchasing has `create-purchase-order` and `download-purchase-order-pdf`. Attachments have `create-attachment-upload` and `download-attachment`. New client onboarding is one of the example uses that the plugin's listing names. Kwame's firm would first connect this client as one it authorizes and choose read-only or read-write ledger access for it.